Agent view in Claude Code served early users as a way to manage long-running agents, Anthropic reported on May 11, 2026. Looping jobs, such as PR babysitters and dashboard updaters, show their next run time right in the agent view list, which is the list holding all of a user's Claude Code sessions.